**I want to reproduce the orchestrator setup from Anthropic's defect-search benchmark. What was the actual configuration? Did the lead agent spin up helpers on the fly?**

No, helpers were not created on the fly. The setup used multiagent orchestration on Claude Managed Agents, the `multiagent_20261001` type, with inline agents and dynamic workflows both turned off.

The orchestrator, meaning the lead agent that delegates, was Claude Fable 5.2, Claude Fable 5.1, or Claude Opus 5.5, running at `high` effort. It had one predefined agent as its subagent, either Claude Sonnet 5.5 or Claude Haiku 5.5, left at that model's default effort. The orchestrator called the subagent once for each of the corpus's 201 parts, with up to 25 calls running at a time.